**Q: I'm scripting admin tasks with the Anthropic Python SDK and can't find anything for access groups or plugins. Where are those methods?**

They are beta methods, so start from `client.beta.organization`. That namespace holds five related resources: `rbac_groups` and `rbac_roles` for RBAC (role-based access control), `plugins`, `plugin_marketplaces`, and `academy.enrollments` for Academy enrollments. All of them call endpoints under `/v1/organizations/`, such as GET /v1/organizations/rbac_groups or GET /v1/organizations/plugins.

The `list` methods share one pattern: each returns a `SyncPageCursor` of its item type. For example, `client.beta.organization.rbac_roles.list(**params)` returns `SyncPageCursor[BetaRBACRole]`, and `client.beta.organization.plugins.list(**params)` returns `SyncPageCursor[BetaPlugin]`. The nested lists for group members, role permissions, plugin versions, installation settings and shares follow it too.